The append-only proof for the Access Transparency transparency log (beta, Compliance API) compares the new checkpoint's tree size with the size you saved on the last run. A new size below the saved one is a failure. With equal sizes, the two root hashes have to match. When the new size is larger, verify the RFC 9162 consistency proof running from your saved size and root hash to the new size and root hash. The root hash is the Merkle tree hash that a checkpoint commits to.